**Protocol, Console, and Network tabs of the MCP Inspector TUI**

These three tabs in the MCP Inspector's terminal interface show what passes between client and server. Protocol (`p`) holds the history of JSON-RPC requests, responses, and notifications. Console (`o`) prints `stderr` from a connected stdio server process. Network (`n`) shows HTTP traffic for SSE and Streamable HTTP servers, and it labels Server Card and AI Catalog requests `DISC`.